**I learned that a dropped stream on a continue request means "resend the same request." Does that change with strict tools or JSON output?**

Yes. Resending the continue request is the general advice for Claude API message threads (beta), but a stream that drops on a request with a strict tool or a JSON output format is handled like output that doesn't match your schema. Run none of the response's tool calls and stop continuing that thread. Build a new request with `system`, `tools`, and this field:

```json
"thread": {"type": "create"}
```

Its `messages` should leave out the interrupted or mismatched response and end with your last message. Continue from the new response `id` afterward.